**Pinning a session to one commit from Go**

*I write Go, and I want each self-hosted agent session to work on one exact revision of our code. Is there a dedicated field for a repo revision, or where should the SHA go?*

Put it in the session's metadata. In Claude Managed Agents (beta), that field is `metadata`, spelled `Metadata` in the Go and C# SDKs, and it is where references to the files for a self-hosted sandbox travel. A commit SHA is one such reference, and an S3 path is another. The field holds only the pointer: Anthropic doesn't mount the repository for you. Your spawn script or `--on-work` handler retrieves the session, reads `Metadata`, and stages that revision into the working directory before any tool runs.